**Recording the algorithm of a tunnel CA**

An administrator writing up a Claude Enterprise MCP tunnel deployment may want to note which algorithm its certificate authority (CA) uses. Two conditions settle the answer: the deployment runs release 3.0.0 of the tunnel stack, from December 15, 2026, and the CA was created by the stack's setup component. In that release, such a CA used ECDSA P-384.